Back from a week's holiday, a solar installer finds that her panel-monitoring agent produced nothing after the first day. It had reached an action that needed sign-off, and nobody was watching.

A paused session in Claude Managed Agents (beta) waits indefinitely. An unattended session therefore needs a client that does one of two things: answers the paused calls, or interrupts the session.

Auto-approving is a tempting fix, but a client that allows every call without showing it to a person is the same as the `always_allow` permission policy, which runs calls with no approval. Have the client show each paused call to someone who reviews it before allowing it, or interrupt the session if no reviewer is available.

One case behaves differently: in a session with async tools, a call waiting for approval doesn't stop the agent's other work.